An operations lead at a photography agency asks a colleague in legal whether the warning letter to a website using their images has gone out. The colleague prepared it with Claude that morning, and the lead assumes it was delivered automatically.

It was not. The colleague used the send mode of the `/ip-legal:cease-desist` skill, from the ip-legal plugin in Anthropic's claude-for-legal repository:

```
/ip-legal:cease-desist --send
```

Despite the flag's name, the skill lists sending the letter among the things it does not do: "Drafting only. The user sends, after approval." Send mode drafts a cease-and-desist letter calibrated to the user's enforcement posture and runs a gate, a pre-delivery check that surfaces the approver from the practice profile's approval matrix. Delivery to the website's owner is left to the colleague, once approval has been given.